**The `agents` option and the `Task` tool**

`agents` is the field of `ClaudeAgentOptions` that registers sub-agents in the Claude Agent SDK for Python. It is a dict that maps a name, such as `"researcher"`, to an `AgentDefinition`. Sub-agents are the main agent's workers and are spawned via the `Task` tool, so the example in Anthropic's Agent SDK workshop puts `"Task"` in `allowed_tools` next to its custom tool.

```python
from claude_agent_sdk import ClaudeAgentOptions

options = ClaudeAgentOptions(
    mcp_servers={"myserver": my_server},
    allowed_tools=["mcp__myserver__tool_name", "Task"],
    agents={"researcher": researcher},
)
```